**Q: Honestly, nobody on my team remembers to open the Claude Security page, and new issues sit there for days. How do we hear about them where we already work? We're on Slack and Jira.**

Wire Claude Security webhooks into those tools. Webhooks push an event into your own systems in real time when there is a new finding, meaning a newly reported vulnerability. Connected to tools like Slack or Jira, they alert the team so that triage can start without anyone having to check the Claude Security dashboard. You create the webhooks in Claude Security settings. Triage here means deciding what to do with a finding, such as marking it fixed or dismissing it as a false positive or an accepted risk. Claude Security is in beta for Claude Enterprise accounts.